**Worked example: getting a GitHub plugin marketplace to sync in a Claude Team organization**

Priya is an Owner of a Claude Team organization and keeps the company's plugins in a GitHub repository that serves as a plugin marketplace.

*Monday: the repository is refused.* She selects **Sync from GitHub** in **Organization settings** and gets a message that names the repository and the list that refused it. Her organization has a marketplace allowlist, and the repository isn't on it. A member trying from their own plugins page would have seen different wording, either **This marketplace isn't on your organization's approved list. Contact your administrator to get it approved.** or **Your organization has blocked this marketplace. Contact your administrator.** Priya adds the repository to the allowlist and then adds the marketplace.

*Tuesday: a new plugin doesn't appear.* A colleague pushed it to the default branch the evening before, and Priya expected an overnight refresh. Claude never syncs a marketplace on a schedule. She opens the marketplace's page from **Marketplaces** and selects **Re-sync**. The button may read **Check for updates** instead, and the row menu on **Marketplaces** offers the same action.

*Wednesday: she automates it.* In the page's **Sync** section she turns on **Sync automatically**, which requires a webhook on the repository. From then on, a push to the default branch starts a sync, and the manual button remains the only other trigger.

*Thursday: a sync fails.* The marketplace's page shows the date of the failure and the reason. Because this sync skipped some plugins, a **View affected items** link appears too, and Priya follows it to see which ones.